**Testing `"onFailure": "block"` in Claude Code**

`"onFailure": "block"` (Claude Code v2.1.295 or later) can be tested with a missing file. Take a `PreToolUse` hook on Bash that runs `node` with `check-command.js` in `args`, leave the script absent, and ask Claude to run something like `ls`. Claude Code blocks the call and reports an error such as this one, with node's output trimmed to one line:

```text
PreToolUse:Bash hook error: [node ${CLAUDE_PROJECT_DIR}/.claude/hooks/check-command.js]: failed; blocking because onFailure is "block"
Error: Cannot find module '/path/to/project/.claude/hooks/check-command.js'
```

A timeout produces `timed out` where this says `failed`. With `onFailure` unset, the missing script is only a non-blocking error and `ls` runs.